**Why an extended thinking request fails on Claude 4.7**

Picture a Go service that uses extended thinking and has just been pointed at Claude 4.7. Its Claude API calls start coming back with status 400. One setting to check is the field the Go SDK calls `BudgetTokens`, a name it shares with the C# SDK; Java and PHP code writes it `budgetTokens`. All of these stand for `budget_tokens`, which Claude 4.7 and every later model reject with that error. The migration path is adaptive thinking, with effort controlling depth.